PDF support on Claude Platform has the status of a stable feature, and every active Claude model can process PDFs. The supported list includes `claude-opus-5-6`, `claude-sonnet-5-6`, `claude-haiku-5-5`, and `claude-fable-5-2`, among others. The feature is also eligible for zero data retention, abbreviated ZDR. That eligibility carries a condition: restrictions apply when the model in use is one of the Covered Models.